`auto`, `always_ask` and `always_allow` are the three permission policy types in Claude Managed Agents (beta), where a permission policy governs whether a tool call runs. Under `auto`, the server determines what happens to a call: it allows it, denies it, or asks you. Under `always_ask`, every call is held until you approve it. Under `always_allow`, calls run with no check.